**Glossary: terms for EFS customer-owned storage on Amazon S3**

Enterprise Frontier Safeguards (EFS) is in beta. Its customer-owned storage keeps a workspace's Sealed Safety Data in a bucket in your own cloud account. These terms come up in an Amazon S3 setup.

**Storage destination.** The Claude Console's record of your bucket. You create one from the Data retention page: select **Organization** at the top, then click **Connect storage** under **Storage destinations**. A dialog you began earlier resumes with **Finish setup**.

**`RoleDigest`.** A 20-character value that belongs to a single setup. It sits in the middle of every IAM role name: `anthropic-efs-<RoleDigest>-<ending>`.

**Role ending.** The last part of a role name, which identifies the one kind of work that role allows. The seven endings are `ingest`, `read`, `maintenance`, `media-erasure`, `verify`, `transcripts` and `review`.

**Broker roles.** The roles in Anthropic's AWS account `804820989669` that your roles trust. Their names start with `anthropic-storage-broker-`, or `anthropic-review-broker-` in the case of your `review` role. The caller must also be inside Anthropic's AWS organization.

**External ID and source identity.** Two further conditions in every trust policy. A caller has to present your external ID and a source identity from the set permitted for that role.

**`safeguards-data/`.** A parent prefix. `ingest`, `read`, `maintenance`, `media-erasure` and `verify` hold the same permissions on their prefixes beneath it, such as `safeguards-data/slab/`. The bucket policy and lifecycle rules extend there as well.

**`ReviewExpiryDays`.** The single value you may set once the bucket and roles exist. Any other change to the bucket, its bucket policy, its KMS key's policy or the roles makes Anthropic's checks fail if they find it.